Whatever code a plant uses to explain a stoppage should reach the daily report exactly as the plant wrote it. Version 3 of the downtime record contract in Anthropic's claude-for-manufacturing plugin (repository claude-plugins-official) enforces this with the instruction "Do not remap it to a canonical vocabulary on the way across." The crossing in question runs from the `breakdown-diagnosis` skill, which produces the record, to the `daily-production-report` skill, which reads it, and the field concerned is `reason_code`.